**Q: We run Claude Desktop through AWS, and I remember it having only Cowork and Code, with no regular chat. Is that still the case?**

That was true until June 22, 2026, but it has changed. On that date Anthropic announced that organizations using Claude Desktop through AWS, Google Cloud, and Microsoft Foundry now get the full Desktop experience: chat, Claude Cowork, and Claude Code, all in one app. Before the announcement, customers on those three platforms only had access to Claude Cowork and Claude Code, so chat is the addition. Anthropic says that one deployment now covers every role in an organization.